**Glossary: terms in a Claude Managed Agents configuration**

The entries below define the vocabulary used when setting up an agent in Claude Managed Agents (beta). Field names appear in their JSON and Python spelling.

**Agent.** A configuration that can be reused and that carries a version. It sets a persona and a set of capabilities by packaging five things together: the model, the system prompt, tools, MCP servers and skills. That package shapes how Claude behaves while a session runs.

**System prompt (`system`).** The text that fixes how the agent behaves and what persona it takes on, for example "You are a helpful coding agent."

**User message.** Input that describes the work to be done. It is separate from the system prompt, so a request such as fixing a particular failing test belongs in a user message.

**Tools (`tools`).** The list of tools that the agent can use. Three kinds share this one field: pre-built agent tools, MCP tools and custom tools.

**MCP servers (`mcp_servers`).** Model Context Protocol servers, which bring in third-party capabilities in a standardized form.

**Skills (`skills`).** Sources of domain-specific context, supplied to the agent with progressive disclosure.

**Multiagent setting (`multiagent`).** The field that allows an agent to pass work to other agents. The handoff can go to subagents or take place in dynamic workflows. The same field can optionally let the agent consult an advisor model.

**`multiagent_20261001`.** A type for the `multiagent` field. Choosing it leaves dynamic workflows switched on, and they stay on unless you disable them.